# Scenario: adding a second replica to a Linked billing refresher

A team refreshes its customers' Linked billing access tokens (Claude Platform OAuth, a beta service) with Anthropic's Python sample, and plans to run two replicas of the service. Which safeguards carry over?

```python
connection_locks: defaultdict[str, threading.Lock] = defaultdict(threading.Lock)

with connection_locks[connection_id]:
    tokens = load_tokens(connection_id)
    if tokens.on_hold:
        raise hold_error(connection_id, f"Reason: {tokens.hold_reason}.")
    ...
    held = replace(tokens, on_hold=True, hold_reason="lost")
    save_tokens(connection_id, held)
```

Here `load_tokens()` and `save_tokens()` are the team's secret store functions, and `hold_error()` builds a `RefreshOnHoldError`.

**The lock doesn't carry over.** Each connection ID gets its own `threading.Lock`, held from the read of the stored tokens through the write of the new ones. It coordinates threads in one process and nothing more. Two replicas could each read the record before either has written the hold, and both would send the same refresh token. The team has to supply a lock that every replica shares, covering the same span.

**The hold does carry over**, provided the replicas use one secret store. It's written before the token goes out. Suppose replica A is killed during a deploy while it waits for `auth.claude.com`. The record still says `on_hold=True` with the reason `"lost"`, so replica B, or a restarted A, raises `RefreshOnHoldError` and sends nothing.

**Failover logic needs care.** An engineer suggests catching that exception and letting the other replica try. This must not be done: `RefreshOnHoldError` says that the refresh token can't safely go out again, and a replaced token that arrives after 30 seconds ends the connection and revokes every token. The exception that leaves room for a later attempt is `httpx2.HTTPStatusError`, raised for a refusal that keeps the refresh token usable.